A technical writer has Claude check her product docs for broken links every week. Scanning the list of past runs, she sees one row ending in "Error", one in "Cancelled", and several ending in neither word. She wonders whether the plain rows prove the links were fixed.

Under **History** on the detail page of a Claude Code cloud scheduled task (research preview), a finished run's row ends with **Error** if the run failed, **Cancelled** if it was cancelled, and neither word if it succeeded. The **Status** filter names these outcomes **Failed**, **Cancelled**, and **Succeeded**, so she filters on **Failed** to find the Error rows.

The plain rows don't prove the work got done. All three outcomes describe how the session ended. Whether Claude completed what her prompt describes is a separate question, and she answers it by clicking the run and reading its transcript.